**Labeling a tool and declaring that it changes nothing**

A custom tool that leaves its environment unmodified can say so in the Python Agent SDK by setting `readOnlyHint=True` on its `ToolAnnotations`; left unset, that hint defaults to `False`. To attach a title that people can read, set the `title` field, whose default is `None`. Both go through the `annotations` argument of `@tool`, and neither is meant to drive a client's security choices.

```python
from claude_agent_sdk import tool, ToolAnnotations


@tool("greet", "Greet a user", {"name": str},
      annotations=ToolAnnotations(title="Greeter", readOnlyHint=True))
async def greet(args):
    return {"content": [{"type": "text", "text": f"Hello, {args['name']}!"}]}
```